**Q: I'm new to building agents. If I want mine to talk to Slack or GitHub, I have to write the OAuth handling and the API wrappers myself, right?**

No. The Model Context Protocol (MCP) takes on that work, according to Anthropic's article "Building agents with the Claude Agent SDK" (September 29, 2025). The article describes MCP as providing standardized integrations to external services, with authentication and API calls handled automatically.

For a developer using the Claude Agent SDK, Anthropic's collection of tools for building agents on top of Claude Code, this means an agent can be connected to tools like Slack, GitHub, Google Drive or Asana without custom integration code and without managing OAuth flows by hand.